Six months into the year, Owen's US web design studio shows USD 30,000 in net profit. He assumes his estimated tax will be figured on that amount.

The tax-season-organizer skill in Anthropic's Small Business plugin runs its estimated-tax math on projected full-year net profit instead of year-to-date (YTD) profit. Its first move is to annualize:

```
annualized net = YTD net ÷ months elapsed × 12
```

For Owen, that is USD 30,000 ÷ 6 × 12, or USD 60,000. The skill tells Claude to show both figures, each labeled, and all six later calculation steps use the annualized one.

Seasonal businesses are the exception. If Owen ran a snow removal company, the skill would have Claude ask him about it rather than straight-lining the figure across twelve months.